A finance controller preparing for quarter end wants to know whether the company has set money aside for a new lawsuit and whether the case appears in a filing. The record made by `/matter-intake`, a skill in the litigation-legal plugin of anthropics/claude-for-legal, holds both answers in its materiality step.

That step measures the matter against the house thresholds in `~/.claude/plugins/config/claude-for-legal/litigation-legal/CLAUDE.md` and assigns one of four values:

`reserved | disclosed | monitored | none`

Two of the values call for extra detail. For a `reserved` matter, the intake records the reserve amount and whether finance has been notified. For a `disclosed` matter, it records the filing and the footnote location. The result is written under the Materiality heading of the matter's `matter.md` file.